# Decision Guide: Runtime, Network Access, and Tools for a Hosted Agent

Three choices come up early when you plan a tool-using agent on Claude Managed Agents, Anthropic's hosted runtime for stateful agents.

**Who runs the agent loop?** Choose Claude Managed Agents when you want Anthropic to take care of the sandbox, tool execution, and context management. Choose the Claude Agent SDK when you need full control over the loop and over how the agent is deployed.

**How much of the network can the container reach?** Network access belongs to the environment, the container template in which sessions run. The Claude Cookbook data analyst agent uses `"networking": {"type": "unrestricted"}` so that the agent can load plotly from its CDN. The cost is that the agent can then reach anywhere on the internet. For production, replace the setting with a host allowlist.

**Which tools are switched on?** Tools belong to the agent definition. In an `agent_toolset_20260401` entry, `default_config` covers every tool in the set, and each item in `configs` overrides one named tool. When the analysis is offline, as it is for the data analyst, this Python entry fits:

```python
tools = [
    {
        "type": "agent_toolset_20260401",
        "default_config": {
            "enabled": True,
            "permission_policy": {"type": "always_allow"},
        },
        "configs": [
            {"name": "web_search", "enabled": False},
            {"name": "web_fetch", "enabled": False},
        ],
    }
]
```

The tools run under `always_allow`, and the two web tools are off. The second and third choices are configured in different places: the data analyst has both web tools disabled on its agent while its environment still has unrestricted networking.